**Privilege filters in /demand-intake**

"Privilege filters" is question 13 of the `/demand-intake` skill in Anthropic's claude-for-legal repository. It identifies the parts of the sender's internal analysis that must not appear in a demand letter: facts that haven't been verified, doubts about the case, strategic reasoning and prior settlement discussions. The skill warns, "A single badly-worded sentence can waive privilege on related analysis," and it asks for an explicit statement of what stays out of the letter.